Tomás is a marketing consultant who has more than one referral program running in GrowSurf. Before he lets Claude help, he asks a practical question: what does he have to do first, and how will Claude know which program he means?

The GrowSurf plugin's page in the Claude marketplace gives two steps. First, he connects his GrowSurf account; the listing's wording is "Connect securely with your GrowSurf account and choose which program to work with." Second, he picks the program. The choice is his, so if he wants to adjust rewards for one program and read analytics for another, he selects the relevant one. With the account connected and a program chosen, he can use Claude to build and manage GrowSurf referral and affiliate programs.